Every quarter, a grocery-delivery startup swaps the supplier logins that its ordering agent relies on. The developer automating the swap hunts for a "create credential" permission and finds none. On Claude Platform on AWS, credentials live inside a Claude Managed Agents vault and have no IAM actions of their own. They borrow the vault's two actions:

```text
GET    /v1/vaults/{id}/credentials               GetVault
GET    /v1/vaults/{id}/credentials/{id}          GetVault
POST   /v1/vaults/{id}/credentials               UpdateVault
POST   /v1/vaults/{id}/credentials/{id}          UpdateVault
POST   /v1/vaults/{id}/credentials/{id}/archive  UpdateVault
DELETE /v1/vaults/{id}/credentials/{id}          UpdateVault
```

The rotation job needs `aws-external-anthropic:GetVault` to list and look up credentials. It needs `aws-external-anthropic:UpdateVault` to add the new one and to archive or delete the old one. `CreateVault`, `ArchiveVault` and `DeleteVault` apply to the vault itself and are not required for this job.